**Fellow.ai in the Claude Marketplace: A Briefing**

Fellow.ai is a listing in the Claude marketplace, found at claude.com/marketplace/plugins/fellow-ai. Its tagline reads "Chat with your meetings to uncover actionable insights," and the page carries an "Add to Claude" link for adding it to Claude.

The listing describes the product as a link between Claude and a user's meeting ecosystem. By Fellow's own description, that connection supports three activities: searching transcripts, pulling key insights from meeting summaries, and tracking action items. All three are done through natural-language queries, meaning questions phrased in ordinary language. The description opens with the line "Access your meeting knowledge instantly."

Five tools are named on the page:

- `get_action_items`
- `get_meeting_participants`
- `get_meeting_summary`
- `get_meeting_transcript`
- `search_meetings`

Four of the five names begin with `get_` and end with the kind of meeting information involved: action items, participants, a summary or a transcript. The fifth, `search_meetings`, is the only one named for a search. Three of the four `get_` tools share the prefix `get_meeting_`, while `get_action_items` does not include the word "meeting."

Participants appear in the tool list through `get_meeting_participants`, although the descriptive sentence on the listing mentions only transcripts, summaries and action items.